**Choices on the "New permissions required" prompt**

The "New permissions required" prompt in Claude in Chrome (paid plans) appears on websites where Claude needs approval for every action, and it offers three options. "Allow this action" covers a single action. "Always allow actions on this site" gives ongoing permission for that website and is meant only for sites you completely trust. "Decline" prevents Claude from taking the action.